**Q: A colleague told me to run Binder Gauntlet on a single GPU before touching our cluster, even though the cluster is where we'll end up. Is that really the advice?**

Your colleague is right. The cluster README for Binder Gauntlet, Anthropic's plugin for designing and checking de novo miniprotein binders, says to do Route A, the single-GPU setup, once before Route B, where each GPU step runs as a batch job under Kubernetes or Slurm. The purpose is to prove `TOOLS.md`, the file you write to tell Claude how to call each design tool, before the cluster adds its own unknowns. Those unknowns are real: the README describes Route B as not yet run on a customer's cluster and expects adjustments to node selection, storage and the image.